**`status: "running"` and tool result clearing**

`status: "running"` is an answer that an application can give to a tool call when using async tools on the Claude API. A call answered this way is exempt from `clear_tool_uses_20250919`, the tool result clearing strategy of beta context editing. The strategy leaves the call alone, and it leaves all of that call's results alone too, even after the call has ended. The call isn't counted for `keep` or for a `trigger` measured in `tool_uses`. Its tokens remain in the prompt.